**Q: Can people just enable memory inside Claude Desktop sometime after their first Claude Enterprise sign-in? Anthropic has turned on memory migration for our organization.**

That can be too late. With the migration of memory on, each user's memory should already be on before they first open Claude Enterprise in Claude Desktop. With **Chat and Cowork unified** on, Claude Desktop can begin moving migrated projects to the user's Claude account within minutes of that first open, and a project that moves while memory is off goes without its memory, which stays in Claude Enterprise on the computer.

Unless memory is already on for your users, have them turn it on at claude.ai in a browser first. Also update every computer to Claude Desktop 6.6395.0 or later before the configuration change.